**Decision path: which block does this Claude Tag change need?**

Answer in order. The path assumes a Claude Enterprise organization, because the Claude Tag API, which manages Claude's settings in Slack, is a beta available to no one else.

**1. Does Terraform fit at all?**
Yes, if the rest of your configuration is in Terraform and you want a plan to inspect before Claude's Slack settings change. The changes get the same review as your infrastructure. If you operate your own pipeline, stop here and sync settings from version control through the Claude Tag API.

**2. Channel or workspace?**
For a workspace, go to step 4: `anthropic_beta_claude_tag_slack_workspace` acts on a workspace that's already set up. For a channel, continue.

**3. Does a Claude Tag API lookup return the channel?**
If it doesn't, write an `anthropic_beta_claude_tag_slack_channel` resource block and you're done. If it does, the channel is already set up, so continue.

**4. How will the stored settings survive?**
Pick one of two methods:

- Write a resource block whose `settings` lists each value you want to keep.
- Write an `import` block.

Anything else lets the first apply clear the stored settings that `settings` omits. They're unrecoverable, and losing them can flip Claude on or off.

**5. If importing, which ID?**
Use Claude Tag's ID and never Slack's.

| Target | `to` address type | `id` |
|---|---|---|
| Channel | `anthropic_beta_claude_tag_slack_channel` | the `slch_` ID |
| Workspace | `anthropic_beta_claude_tag_slack_workspace` | the `slws_` ID from List Slack Workspaces |

```hcl
import {
  to = anthropic_beta_claude_tag_slack_channel.incidents
  id = "slch_011CZkZmRt4vNq8sHbYw2KdX"
}
```